**Questions and answers on customer-inquiry-intake (Claude for Manufacturing)**

*What is this skill part of?*
It belongs to Claude for Manufacturing, a plugin in Anthropic's claude-plugins-official repository. The plugin's README describes it as a reference implementation that is not actively maintained or monitored and is provided as is.

*Why not simply label every problem field "incomplete"?*
The skill's reference file, `registers.md`, says that two distinct states are collapsed under that word everywhere else. One is missing, where a field was never stated. The other is ambiguous, where it was stated contradictorily in two places. The skill gives each state its own register, or list, and the reference credits that separation with most of the value of a structured intake.

*A customer asks for prices at 100, 500 and 1,000. Can one representative quantity stand in for all three?*
No. The skill tells Claude never to average a set of price breaks or a range. An average of 533 would destroy what the downstream `quote-build` skill is for. Setup cost amortizes across quantity, and the reference calls that the entire reason unit price drops with volume and the reason quantity breaks exist.

*In what form do open questions reach the estimator?*
They are meant to arrive as a sendable email and not as a checklist. Claude is told to put them in the order a person would ask them and to include enough context that the customer does not need to reopen the file to reply.

*Why does the format of the questions matter?*
According to the reference, a bulleted list of field names leaves the estimator with a to-do list, whereas a short, clear note gets the answer back today. It names that same-day answer as "the metric this chain ships against."